**Configure new app** is the Google Admin console action that allows the Claude Console for Claude Models on Google Cloud (Anthropic managed). An administrator with the **Service Settings** privilege finds it at **Security > Access and data control > API controls > Manage App Access**, under **Configured apps**, and searches for this client ID:

```text
713353885684-ipfv4m15r2hpjl35kb76napu1lghk3mc.apps.googleusercontent.com
```

The administrator clicks the app, sets **Scope** and **Access to Google data**, and clicks **Finish**. Keeping the top organizational unit selected under **Scope** covers everyone. **Select org units > Include organizations** picks the units of people with `roles/claude.admin`.